**Our MCP server has asked users for base64 strings for ages. If declarative file inputs arrive, will there be guidance on switching over?**

That guidance is planned. Documentation is one of the in-scope areas of the Model Context Protocol (MCP) File Uploads Working Group, and it has two pieces: specification sections that cover how file inputs are declared, and a migration guide for servers that currently rely on ad-hoc base64 instructions. Your server fits the audience for the second piece. Bear in mind that the mechanism you would migrate to is anchored on SEP-2356, "Declarative file inputs", which the charter still showed as Draft when it was last changed on 2026-10-21.